Maren builds a tutoring app on the Zoom Video SDK and wants to count how long each person spends in a lesson from inside the app itself, as the lesson runs. Video SDK billing uses participant-minutes, the sum of each participant's session duration, so that count is her usage.

The "Minutes Calculation for Billing" guide in the partner-built Zoom plugin, in the GitHub repository anthropics/knowledge-work-plugins, covers her case as Method 3, Client-Side Tracking. Methods 1 and 2 use the Session Quality API and real-time webhooks; Method 3 tracks usage locally in the SDK application. The guide supplies two sample classes, both named `UsageTracker`: one for React Native/JavaScript and one for Windows/C++. Maren's app is React Native, so she starts from the JavaScript class, while a colleague on a Windows build would take the C++ one.